The advisor form of a thread's `agent` value marks an advisor thread in the thread list of a Claude Managed Agents (beta) session. Such a thread runs one consultation with the advisor model, and its `agent` holds the model you configured:

```json
{ "type": "advisor", "model": "claude-opus-5-6" }
```

Its `parent_thread_id` is the primary thread. These threads are exempt from the limit of 25 child threads. Advisor models aren't available on Amazon Bedrock.